How does Anthropic learn that a cloud account used for Claude is really yours? It relies on a short setup in your cloud that nobody except an administrator of the account is able to run. The Verification Portal, where organizations request Anthropic's programs, checks the result. What you link depends on the cloud: an account on AWS, a project on Google Cloud, or a subscription on Azure. Any of these, once proved this way, is a linked cloud account.